**When one activity applies to several organizations**

Certain events are relevant to more than one organization at once: some changes to a parent organization's security settings, and some sign-ins, failed sign-ins and sign-outs. The Claude API's Compliance API activity feed writes a separate record of such an event for every organization concerned. These records do not share an `id`, and the receiving organization is named in each record's `organization_id` and `organization_uuid` fields. In `GET /v1/compliance/activities`, these records are called copies.